Dele builds an internal dashboard that shows what each of his company's agents can use. To lay out the columns, he must know how many kinds of tool entry can turn up and what they are called.

There are four. In the public-beta Anthropic Terraform provider, the `anthropic_beta_bedrock_agent` data source retrieves a Managed Agents agent on Amazon Bedrock, and its `tools` list holds the tool configurations available to the agent, with every default filled in. The list has four read-only nested attributes: `agent_toolset_20260401`, `custom`, `mcp_toolset` and `memory_toolset_20261030`. Two of the names end in digits that are part of the identifier, so Dele copies them exactly. Breaking changes remain possible while the provider is in beta.

```hcl
data "anthropic_beta_bedrock_agent" "support" {
  agent_id = var.agent_id
}

output "tools" {
  value = data.anthropic_beta_bedrock_agent.support.tools
}
```